`ANTHROPIC_WEBHOOK_SIGNING_KEY` holds the `whsec_…` key for the Anthropic webhook of the claude-quickstarts Slack × Claude Managed Agents bridge. The key comes from Claude Console under Manage → Webhooks, where you register `<url>/managed-agents/webhook` (with `<url>` being the bridge's public URL) and subscribe to `session.status_idled` and `session.status_terminated`. The endpoint must be registered in the same workspace as your Anthropic credentials.